**Turns out our "correct answers" column was generated by the model we're migrating away from. Is the eval ruined?**

The inputs may be fine, but the scoring is biased. When the expected ("gold") outputs in an eval for a Claude app come from a model under comparison, reference-match scoring, which grades by agreement with the gold, rewards imitation of that model. The incumbent in a migration is the case to watch most: a candidate earns points for resembling the old model.

Say so openly to whoever will act on the score, then change the approach. Prefer a rubric judge, which grades an output against stated criteria, or a pairwise judge, which compares two outputs directly. Alternatively, have a human verify a sample of the expected outputs before you rely on them.